**How to get blocked plugins back in Claude Desktop on a Claude Enterprise plan**

These steps are for owners of a Claude Enterprise organization whose members find synced plugins blocked in Claude Desktop. They follow Anthropic's Claude changelog entry of December 7, 2026.

1. **Match the symptom.** For Enterprise organizations with the "Plugins and skills" switch off, synced plugins have been blocked in Cowork and in the Code tab in Claude Desktop since November 30, 2026. The block in chat is older: it was already in place before that date.

2. **Check the switch under both of its names.** "Plugins and skills" used to be called "Skills". An organization that turned Skills off earlier is covered by the block in Cowork and the Code tab, because the old name and the new name refer to the same switch.

3. **Turn on both settings.** Owners restore plugins in Claude Desktop by turning on "Plugins and skills" along with "Cloud code execution and file creation". Anthropic names the two settings together as the way to get plugins back.

4. **Tell members where to look.** On Enterprise plans, the sidebar entry Customize is replaced by a single Plugins page. Members who used to look for skills or connectors will find both kinds listed there as plugins.